The Bubble MCP, the beta connection that lets Claude work on apps in a user's Bubble account, covers data lookups and cleanup as well as building. According to Bubble's listing in the Claude marketplace, users can ask Claude to look up records in their app's development database or its live database. They can also ask it to clear out workflows and fields they no longer use.